Having no eval does not halt a Claude API cost audit. Changes that leave output quality intact, prompt caching and batch processing among them, can still be put forward; these are the free wins. Changes to budgets, effort, model choice or multi-model architecture alter what the model can do, so they wait until an eval exists. `/claude-api cost-optimize` calls that second group tradeoff levers and labels them "needs an eval before applying".